**`telemetry.resource_attributes` in the Claude apps gateway**

`telemetry.resource_attributes` is a key in `gateway.yaml`, the configuration file of the Claude apps gateway. It attaches fixed labels to the telemetry of sessions signed in through the gateway. Each label is an OpenTelemetry resource attribute, and every telemetry destination gets an identical set. The labels apply only when `telemetry.forward_to` and `listen.public_url` are also set, and every gateway replica needs Claude Code v2.1.281 or later.

```yaml
telemetry:
  forward_to:
    - url: https://otel-collector.internal.example.com
  resource_attributes:
    service.namespace: claude
    deployment.environment.name: prod
```